`./scripts/lock` regenerates the dependency lockfiles of the anthropics/anthropic-sdk-java repository. These are the checked-in `gradle.lockfile` files that pin each module's resolved dependency graph. A contributor runs the script after changing dependencies, and the repository's CONTRIBUTING.md says to commit the updated lockfiles alongside the dependency change.

```sh
$ ./scripts/lock
```